**Keeping marketplace plugins current**

Ingrid, a marketing analyst, uses reporting plugins from a marketplace in Claude Desktop's Claude tab. A recurring calendar note reminds her to check for newer versions.

Claude Desktop v20.12914.0 (2026-12-31) added "Sync automatically" for plugin marketplaces that users of third-party (3P) deployments add in the Claude tab. It is on by default for new marketplaces. Plugins that the user hasn't changed update about daily, and an update includes any new hooks and programs. A plugin that Ingrid edited herself isn't covered.

Her administrator can keep the feature off with either of two settings. `disableNonessentialTelemetry` keeps it off. `disableAutoUpdates` does too, but it also stops updates of the app itself. If Ingrid's plugins never refresh, one of these settings may be the reason.